Linking a Function account to Claude for the first time requires Claude.ai or the Claude Desktop App, because the Claude Mobile app cannot complete the initial connector setup. From either supported place, an individual user on Claude Pro, Max, or Ultra in the United States opens Settings > Connectors and looks for the entry named "Function Health". Clicking "Connect" there brings up instructions for logging in with the user's Function credentials.